# Two Ways to Configure a Zoom Meeting SDK App on Linux: config.txt and config.json

The partner-built Zoom plugin in the GitHub repository anthropics/knowledge-work-plugins includes a Meeting SDK Linux reference that shows two configuration formats. The first, `config.txt`, is a list of `key: "value"` lines. The second, `config.json`, is offered as an alternative. The values below are sample data.

```
meeting_number: "1234567890"
token: "eyJhbGciOiJIUzI1NiIsInR5cCI6IkpXVCJ9..."
meeting_password: "abc123"
recording_token: ""
onBehalfOf_Token: ""
GetVideoRawData: "true"
GetAudioRawData: "true"
SendVideoRawData: "false"
SendAudioRawData: "false"
```

```json
{
  "meeting_number": "1234567890",
  "token": "YOUR_JWT_TOKEN",
  "meeting_password": "abc123",
  "recording_token": "",
  "remote_url": "https://your-auth-endpoint.com",
  "useJWTTokenFromWebService": "false",
  "useRecordingTokenFromWebService": "false"
}
```

| Keys | config.txt | config.json |
|---|---|---|
| `meeting_number`, `token`, `meeting_password`, `recording_token` | Yes | Yes |
| `onBehalfOf_Token` | Yes | No |
| `GetVideoRawData`, `GetAudioRawData`, `SendVideoRawData`, `SendAudioRawData` | Yes | No |
| `remote_url`, `useJWTTokenFromWebService`, `useRecordingTokenFromWebService` | No | Yes |

Four keys are common to both files, and in each the `token` key holds a JWT (JSON Web Token). Only the text format has the four raw data switches for getting and sending video and audio. Only the JSON format has `remote_url`, which points to an auth endpoint, and the two web service flags. Neither format uses bare booleans: on/off settings are quoted strings such as "true" or "false".

The reference's Docker Compose file, version '3.8', uses the text format. Its `meeting-bot` service mounts `./config.txt` from the host to `/app/demo/bin/config.txt` in the container. That service also mounts `/run/user/1000/pulse`, sets `PULSE_SERVER=unix:/run/user/1000/pulse/native` and runs with `network_mode: host`.